Four thousand museum objects need their records cleaned up, and an agent works through them over many hours. The collections developer worries about runs that end before the list does, and he is still choosing a Claude model.

Anthropic's model-specific prompting guides cover long-running work under different names, so he looks for the wording that each one uses:

| Model | Topic in its guide |
| --- | --- |
| Claude Fable 5.2 (also Claude Mythos 5.2) | Finishing long tasks |
| Claude Fable 5.1 (also Claude Mythos 5.1) | Finishing long tasks |
| Claude Sonnet 5.6 | Research and long agent tasks |
| Claude Opus 5.6 | Research and long agent tasks |
| Claude Haiku 5.5 | Early stopping in long agent prompts |

Once he picks a model, he reads its guide first and then the general techniques, which include agentic systems.